**Q: An elicitation showed up inside a task's `inputRequests` while my client was polling in the background. Since it's just part of a poll response, can I handle it more loosely than a normal one?**

No. Under SEP-2663, the MCP Tasks Extension proposal created 2026-04-27, clients MUST treat each entry in `inputRequests` as they would treat the equivalent standalone server-to-client request. `inputRequests` is the field in which a task with status `input_required` lists what the server needs from the client.

Elicitation is the proposal's own example: an elicitation request surfaced through `inputRequests` is subject to the same trust model and the same user-facing behavior as a direct `elicitation/create` request. Arriving inside a task response changes neither. Whatever your client does for a direct `elicitation/create` applies here as well. SEP-2663 is a Final historical record, and the current MCP specification is authoritative.